`asObject()` is the step that turns a Claude Managed Agents (beta) event's raw JSON into a map in the Anthropic Java SDK. Applied to `_json().orElseThrow()`, it yields an `Optional<Map<String, JsonValue>>`, from which the `"id"` entry is read as a string. The route is used because `id` is a cross-variant field, one that spans the different event variants.

```java
import com.anthropic.core.JsonValue;
import java.util.Map;
import java.util.Optional;

Optional<Map<String, JsonValue>> obj = past._json().orElseThrow().asObject();
String id = obj.orElseThrow().get("id").asStringOrThrow();
```

The variable `past` stands for an event returned by the session's event list.